Fetching further pages only on demand is possible with any Claude API listing in the Anthropic Python SDK. The program holds on to the object that `list()` returned and reads the current items from its `data` attribute. The cursor sits in `last_id`. Moving forward by hand relies on three methods of that same object: `has_next_page()`, `get_next_page()` and `next_page_info()`.

```python
page = client.messages.batches.list(limit=20)
while True:
    print(len(page.data), page.last_id)
    if not page.has_next_page():
        break
    page = page.get_next_page()
```